**One quick second attempt after a lost refresh answer**

When a customer token refresh in Claude Platform Linked billing (a Claude Platform OAuth beta feature) might have worked but no usable answer came back, Anthropic's Python sample allows a single repeat of the identical request. The repeat must start within 4 seconds of the first. A request that hits the 10-second read timeout is already past that limit and is therefore never sent twice. If time has run out, or the repeat brings silence or anything but `200`, the record keeps `on_hold` and `RefreshOnHoldError` is raised. The limit is `SECOND_REQUEST_DEADLINE_SECONDS`.

```python
REQUEST_TIMEOUT = httpx2.Timeout(10, connect=2)
SECOND_REQUEST_DEADLINE_SECONDS = 4  # keep this under the 10-second read timeout
```